**Q: Got an example of a second-pass cleanup prompt for an article Claude wrote?**

Here is one for the second step of a chaining workflow, a pattern where one request to Claude writes a draft and a follow-up request revises it:

```
Revise the article provided below. Follow these steps to rewrite the article: 1. Identify any location where the text identifies the author as an AI and remove them 2. Find and remove all emojis 3. Locate any cringey writing and replace it with text that would be written by a technical writer
```

Provide the article Claude just wrote along with this prompt. The prompt fits a technical article whose first draft broke rules about AI mentions, emojis or professional tone.